**Rewriting our onboarding notes for `ant` 2.0.0. How are credentials supplied, and what does the CLI call them?**

An API key reaches `ant` CLI v2.0.0 through `ANTHROPIC_API_KEY`, `--api-key-stdin`, or `ant auth login`. An authentication token arrives through `ANTHROPIC_AUTH_TOKEN` or `--auth-token-stdin`. The environment route makes a short example:

```bash
export ANTHROPIC_API_KEY="$KEY"
ant models list
```

Refresh any pasted output too. `ant auth status`, the first-run prompt of `ant apply`, and the note about multiple authentication sources now call the credentials `ANTHROPIC_API_KEY` and `ANTHROPIC_AUTH_TOKEN`. Earlier versions printed `--api-key / ANTHROPIC_API_KEY` and `--auth-token / ANTHROPIC_AUTH_TOKEN`, which named flags that v2.0.0 removed.